Rosa, a platform engineer, is trimming the models that her company offers in Claude Desktop on third-party (3P). She plans to drop the Opus entry and wonders whether anything besides chat depends on it.

Skill scanning does. This feature sends the text of user-added skills and plugins to a Claude model to look for signs of malice, and how well a scan detects a malicious skill or plugin depends on the model that runs it. From the organization's model list, Claude Desktop prefers Opus, then Sonnet, then Haiku, then another model.

With Opus on the list, Claude Desktop prefers it for scans. If Rosa removes it, Sonnet is next in the order, followed by Haiku. Size is an exception: a skill with a text file over 100 KB, or a skill or plugin with over 400 KB of text in total, goes to a model that allows larger skills.